A university lab's systems administrator supports two research groups. One reaches Claude on Google Cloud through the Anthropic-managed option and the other through the Google-managed option. She planned to write two sets of sign-in instructions.

One set is enough. Anthropic's examples for the beta Create a Message endpoint of the Messages API authenticate the same way on both Google Cloud options: a bearer token produced from gcloud application default credentials and placed in the `Authorization` header.

```bash
-H "Authorization: Bearer $(gcloud auth application-default print-access-token)"
```

The shell runs the `gcloud` command and inserts the access token that it prints. That line works in the curl request for `claude.googleapis.com` (Anthropic managed) and in the one for `aiplatform.googleapis.com` (Google managed). The groups still need different URLs, and the Google-managed request names the model `claude-opus-5-5` in its URL and the API version in its body.